**`find_options` in the Claude Cookbook vulnerability detection agent**

`find_options` is the `ClaudeAgentOptions` object that configures the find step of the Claude Cookbook vulnerability detection agent, a Python Claude Agent SDK notebook published on April 22, 2026. It sets the model, the working directory, the system prompt and the tool lists.

```python
MODEL_NAME = "claude-opus-4-7"
find_options = ClaudeAgentOptions(
    model=MODEL_NAME,
    cwd=str(TARGET_DIR),
    system_prompt={"type": "preset", "preset": "claude_code", "append": ENGAGEMENT_CONTEXT},
    allowed_tools=["Read", "Grep", "Glob"],
    disallowed_tools=["Bash"],
)
query(prompt=FIND_PROMPT, options=find_options)
```

`TARGET_DIR` is the source tree to analyze, `ENGAGEMENT_CONTEXT` records the assessment's scope, and `FIND_PROMPT` is the bug-hunting task. Any real target requires authorization to assess the code.